The assistant and user message roles have set jobs in a tool use loop with Claude on Amazon Bedrock. Every part of Claude's response is stored as an assistant message before the stop reason is examined, and tool results return to Claude as a user message. With developer-written Python helpers, where `result` holds the response's parts and stop reason, the body of the loop reads:

```python
add_assistant_message(messages, result["parts"])

if result["stop_reason"] != "tool_use":
    break

tool_result_parts = run_tools(result["parts"])
add_user_message(messages, tool_result_parts)
```